**Q: New to mods. I want a simple frame around a panel in the Claude Code terminal, maybe a heavier one for warnings. What are the basic looks?**

Put the content in a `Box`, an element of the tree your mod's `ui.render` hook returns, and set its `borderStyle` prop. Four plain styles cover what you describe. In the terminal they draw as follows:

| `borderStyle` | Lines | Top edge |
| :- | :- | :- |
| `'single'` | Thin, with square corners | `┌──┐` |
| `'round'` | Thin, with rounded corners | `╭──╮` |
| `'double'` | Double | `╔══╗` |
| `'bold'` | Thick | `┏━━┓` |

For an ordinary panel, `'single'` or `'round'` fits, and `'bold'` or `'double'` gives the warning more weight. Spell the name exactly, because an unrecognized value such as `'rounded'` draws no border.